The M&A diligence column reference in Anthropic's claude-for-legal tabular-review skill (`ma-diligence-columns.md`) describes a cut-down first pass for a time-pressured initial screen. By the file's own estimate, 6 columns answer 80% of the early deal questions: `counterparty`, `effective_date`, `term`, `change_of_control`, `assignment` and `termination_for_convenience`. It advises running those six first and expanding the schema once the deal team has prioritized.